Legacy ZDR, or legacy zero data retention, adds a step before and a step after saving a customer-managed encryption key (CMEK) to a Claude Platform workspace. In such an organization, select the workspace on the Claude Console's Data retention page and then select **Standard data retention**, which makes the **Encryption key** setting appear. Once you have clicked **Save**, click **Accept** on the data retention terms. Attaching the key can't be undone.